**Q: What are the steps in the returns-analysis skill, start to finish?**

There are five. The returns-analysis skill, part of the valuation-reviewer plugin in Anthropic's anthropics/financial-services repository, opens by gathering deal inputs for a private equity transaction: entry, financing, operating and exit assumptions. Step two calculates base case returns, including MOIC (multiple on invested capital) and IRR (internal rate of return). Step three builds two-way sensitivity tables, and step four runs a scenario analysis with Bull, Base and Bear cases. The fifth step produces the output, which is an Excel workbook together with a one-page returns summary for an investment committee deck.